**Why does each audience under `agent_identity` need a `urls` list? In self-hosted Claude Managed Agents it looks like a duplicate of `audience` to me.**

They do different jobs. `audience` names one receiver, while `urls` are the URL prefixes of the MCP servers that can receive a token for it:

```yaml
agent_identity:
  direct:
    audiences:
      - audience: https://mcp-gateway.example.com
        urls:
          - https://mcp-gateway.example.com
```

So `urls` limits where your server sends the agent token, the signed JWT that names an agent. The limit matters because whoever holds a token can act as the agent at its audience until the token expires. List only MCP servers whose operator you trust.